An office manager, Helen, is designing team shirts in a Claude chat and hesitates before going further. She worries that one stray message might buy thirty shirts on the company's behalf, or that she will be asked to type card details into the conversation.

Neither happens with the Merch Maker plugin, according to its Claude marketplace listing. Payment and checkout take place securely on merchmaker.ai, never in the chat. The listing also states that Merch Maker never places an order or takes payment on its own. The user confirms and pays on the checkout page. Helen can keep choosing and refining designs in the conversation, and the purchase happens only when she goes to the merchmaker.ai checkout page, confirms, and pays there herself.